krea-generate is a skill in the Krea plugin for Claude that supplies model recommendations and prompting guides. According to its description, it should be used before any image, video, edit, or enhancement generation, with one exception: the simplest one-shot request. It is one of four skills in the plugin, along with faceless-video, krea-marketing, and krea-motion.